**The `server` field in `managedMcpServers`**

In Claude Desktop on third-party (3P) deployments, the `server` field of a `managedMcpServers` entry names an MCP server that is bundled inside the app. It takes the place of the `url`, `transport`, or `command` fields that remote and stdio entries use. For the built-in GitHub server, the field looks like this inside the entry:

```json
"server": "github"
```

An entry must not combine `server` with any remote or stdio field. Claude Desktop rejects an entry that mixes them.